**I heard bring-your-own-key with Google Cloud KMS is a Claude Enterprise-only thing. True?**

It's wider than that. A Google Cloud KMS key can be used as a customer-managed encryption key (CMEK) in Claude Platform, in Claude Enterprise, or in Claude Models on Google Cloud (Anthropic managed).

Whichever of the three you use, the same organization-level conditions apply before you start:

- CMEK is turned on for your organization.
- The Compliance API is on.
- Anthropic has approved your organization for Access Transparency.

With those met, you create the key in Google Cloud, give Anthropic access to it, and add it in Claude.